A developer who forks another project's plugin may submit the fork to the Claude plugin directory, since forking is permitted. The fork does need to be renamed in its manifest, `.claude-plugin/plugin.json`. Keeping the original project's name doesn't block submission, but the version then waits for review by Anthropic before going live. The developer portal's validation report titles this hold **Fork uses the upstream project’s name**.